The finance director of a gym chain has seen member retention reported three different ways this quarter. She wants one written version that says what the number means, how it is computed and where it comes from.

Anthropic's data plugin, in the anthropics/knowledge-work-plugins repository, includes the data-context-extractor skill, whose template for a generated data analysis skill documents each key metric with five fields:

```markdown
### [METRIC_1_NAME]
- **Definition**: [PLAIN_ENGLISH_EXPLANATION]
- **Formula**: `[EXACT_CALCULATION]`
- **Source**: `[TABLE_NAME].[COLUMN_NAME]`
- **Time grain**: [DAILY/WEEKLY/MONTHLY]
- **Caveats**: [EDGE_CASES_OR_GOTCHAS]
```

Definition explains the metric in plain English, and Formula gives the exact calculation. Source names the table and column. Time grain states whether the metric is daily, weekly or monthly, and Caveats records edge cases or gotchas. Retention would get one such entry under Key Metrics, and each further metric repeats the same format.